# Postmortem: a browser prototype that stopped working in the production organization

**Summary.** A team built a chat prototype whose JavaScript called the Claude API (`api.anthropic.com`) straight from the browser. It ran under a recently created sandbox organization. When the team pointed it at the company's production organization, the API rejected every request.

**Cause.** The production organization has a zero data retention (ZDR) arrangement, and the sandbox does not. The Claude API refuses cross-origin (CORS) requests from organizations with ZDR, so browser code cannot reach it directly.

**Why the two organizations differed.** The team had assumed that ZDR belonged to the whole account. It is enabled organization by organization on the Claude API, on Claude Platform on AWS and on Claude Models on Google Cloud (Anthropic managed). Nothing carries over automatically, and nobody had asked the Anthropic account team to enable ZDR for the sandbox.

**What the arrangement is.** Production runs under legacy zero data retention (Legacy ZDR). Once the API response has been returned, Anthropic holds no customer prompts or responses at rest, unless storage is needed to comply with law or combat misuse. Anthropic's zero data retention article on privacy.claude.com lists what is still kept.

**A terminology detour.** One engineer read "ZDR" in Anthropic's documentation as Enterprise Frontier Safeguards (EFS ZDR), a different arrangement that is in beta. During the EFS ZDR rollout, "ZDR" means Legacy ZDR everywhere in the documentation except the Enterprise Frontier Safeguards guide.

**Actions.**

1. Move the Claude API call to the team's own back end, and have the browser talk only to that server.
2. Record which organizations have ZDR enabled.
3. Route any request for ZDR on a new organization to the Anthropic account team.